**What makes `configs` on the browser toolset invalid?**

On the Claude API's `browser_toolset_20260801` entry, `configs` holds per-member settings, where a member is one of the toolset's individual tools, such as `navigate` or `read_page`. Four mistakes lead to `invalid_request_error` before Claude runs:

1. A key doesn't match the name of any member.
2. A member's value includes some field besides `enabled` and `defer_loading`, the only two allowed.
3. The enabled members disagree on `defer_loading`. Their values must all match.
4. The configuration switches off everything, leaving no member enabled.

The third rule means you can't defer one enabled member while leaving another enabled member undeferred. For the fourth, keep at least one member on.